Night-shift summaries at a semiconductor fab split claude.ai chats at midnight. A technician's question, sent shortly before twelve, lands in Tuesday's summary, while Claude's reply appears alone in Wednesday's. The developer suspects a time zone bug.

The cause lies in how the Compliance API stamps messages. In the Get chat messages response, `created_at` means different things by `role`. For a user message it is when the message was sent. For an assistant message it is when Claude finished generating the message. A reply that completes after midnight therefore carries the next day's timestamp, even though the question was sent the day before.

The summary tool can keep such pairs together by filing each assistant message under the date of the user message that precedes it in `chat_messages`, which is sorted by `created_at`. The endpoint is available only to Claude Enterprise organizations.